An auto detailer asks for an ad that "sounds like a deal." He has not set a promotional price, offered a guarantee or mentioned any certification, but he assumes a punchy number or a "satisfaction guaranteed" line would help.

In Anthropic's Small Business plugin, the ad-manager skill draws a hard line here. It tells Claude never to invent a price, guarantee, discount or credential in an ad. The test is whether the owner said it: if he has not, it does not go in. The skill calls this a legal exposure rather than a style preference, so it is not something to relax for a catchier headline. For the detailer, any discount, guarantee or certification can appear in the copy only once he has actually stated it himself.